**Q: Our MDM profile turns on Claude Code's sandbox and a managed settings file holds the egress allowlist. The allowlist does nothing, and there's no error. Why?**

That is the default behavior, and Anthropic's enterprise guide to securing coding agents (November 23, 2026) uses this exact case as its example. Claude Code applies only the highest-ranked managed settings source that has a policy key and ignores the others with no warning, apart from a few keys read from every admin source. The order is server-managed settings, then MDM or OS policy, then managed settings files, then the HKCU registry. Your MDM profile outranks the file, so the allowlist never applies.

Setting `managedSourcesBehavior` to "merge" combines the admin sources.